**We're weighing a pilot of our own, and I'm curious what GitLab got out of theirs beyond the headline percentages. Anything less numerical?**

Anthropic's GitLab case study lists three further results from GitLab's initial Claude for Work pilot, in addition to the 98% satisfaction among surveyed team members and the 25–50% productivity gains. First, GitLab saw significant time savings in two areas: responding to RFPs (requests for proposal) and generating content. Second, collaboration and skill sharing across teams improved. Third, GitLab team members became more likely to take on complex tasks.